A carried fix in the pull request review crew (anthropics/claude-quickstarts) is an earlier fix that stays in the offer after a later push, at no model cost. It must still apply and still pass, and its earlier review must not have failed it or objected to it. The comment says it was carried from an earlier push, that its tests ran again and that it was not reviewed again. When the run has new fixes to review, carried ones are reviewed with them. A fix that no longer applies or passes goes back to the patcher.